**`handle_computer_action(name, tool_input)`: cases and fallthrough**

`handle_computer_action(name, tool_input)` is sample Python that maps a member name from Claude Platform's computer use toolset (`computer_toolset_20260801`) to one of your handler functions by means of `match name`. The `type` case reads `tool_input["text"]`. Any name without a case, whether unknown or not yet implemented, reaches the final line and raises `ValueError`.

```python
def handle_computer_action(name, tool_input):
    match name:
        case "screenshot":
            return capture_screenshot()
        case "left_click":
            return click(tool_input.get("coordinate"))
        case "type":
            return type_text(tool_input["text"])
    raise ValueError(f"Unknown or unimplemented member: {name}")
```